Claude Opus 4.5 has extended thinking at available status on six platforms: the Claude API, Amazon Bedrock (bedrock-runtime), Claude Platform on AWS, Claude Models on Google Cloud (Anthropic managed), Claude Models on Google Cloud (Google managed) and Microsoft Foundry hosted on Anthropic. Extended thinking is the legacy Messages API setting that gives Claude a reasoning token budget through `budget_tokens`. Two platforms leave Claude Opus 4.5 off their list for the feature: the Amazon Bedrock variant that is not bedrock-runtime, and Microsoft Foundry hosted on Azure.